**Which kinds of sources does the research-agent demo's `/research` command favor, and what does it say about sources that disagree?**

The Source Quality step, the third of five in the `/research` command of Anthropic's claude-agent-sdk-demos research agent, names three kinds to prioritize: academic papers, official docs and reputable news. It also tells Claude to cross-reference claims from multiple sources. For disagreements, the instruction is "Note any conflicting information", so a conflict between sources is meant to be recorded. The command's Quality Standards return to the same point later in the file, asking Claude to flag areas where information is uncertain or conflicting.